**Non-promptable offerings on Claude Platform**

On Claude Platform, classifying an Enterprise Frontier Safeguards (EFS) offering as non-promptable brings two allowances. You can serve all of the offering's end customers (your own customers), and one user profile marked as non-promptable can cover them. One group is excepted: end customers who store their own safety data and review their own Safety Cases. They must be eligible, the shared profile doesn't cover them, and you create a separate user profile for each.